A machine learning engineer plans to fine-tune a language model on data gathered from many contributors. She assumes that a few bad files would be drowned out, and that later safety work would clean up the rest. Anthropic's guide "Zero Trust for AI Agents" challenges both assumptions under model supply chain risks, which include poisoned weights and compromised fine-tuning data that introduce backdoors persisting through deployment. A backdoor is hidden behavior planted by an attacker. The guide reports Anthropic research demonstrating that injecting just 250 malicious documents can successfully backdoor large language models ranging from 600 million to 13 billion parameters. It adds that these backdoors persist through safety training, including supervised fine-tuning and RLHF (reinforcement learning from human feedback).